Taking a Model Context Protocol (MCP) extension from Experimental straight to Stable or into the core specification is prohibited unless the Core Maintainers waive the requirement, and their waiver has to be a recorded vote. Without that vote the extension must pass through Beta, which it enters by an Extensions Track SEP. The MUST NOT rule against skipping Beta is part of SEP-3392, "Extension Lifecycle", created on 2026-09-25 and preserved at Final status as a historical record.